"Which packages do I actually need?" Tomás, a freelance Node developer, has an empty folder and a client who wants their inventory API reachable from Claude as a hosted service.

The `build-mcp-server` skill in Anthropic's mcp-server-dev plugin answers this in its TypeScript scaffold for a remote MCP server, a web service that offers tools for Claude to call. Three commands prepare the project:

```bash
npm init -y
npm install @modelcontextprotocol/sdk zod express
npm install -D typescript @types/express @types/node tsx
```

The second line brings in the runtime dependencies. In the scaffold, `@modelcontextprotocol/sdk` supplies the server and transport classes, `zod` describes tool inputs, and `express` handles the HTTP route. The third line adds development dependencies: `typescript`, `@types/express`, `@types/node` and `tsx`. Tomás then writes the server code in `src/server.ts`, the file the scaffold uses.